Many more tokens with nothing to show for them is the risk at the top setting of Claude Sonnet 5.6, and for that reason `high` and `xhigh` should be tested ahead of `max` whenever `medium` falls short. The bottom setting, `low`, saves tokens while the model verifies its work less. These five values belong to Claude Platform's effort parameter, and Claude Sonnet 5.6, the model combining speed and intelligence best, supports every one.